**Where do I start with a security review for Agent Skills across my company?**

*I've been asked to "sign off on Skills security" for our organization and I'm not sure what that even covers. Is it one review?*

It is really two questions, and it helps to keep them apart. The first asks whether Agent Skills are safe in general. That is a platform-level matter, addressed by the security considerations in the Agent Skills overview. The second asks whether one particular Skill is safe to deploy. You answer that per Skill, before approval, using two tools: a risk tier assessment, which rates indicators like code execution or network access as High or Medium concern, and a review checklist of concrete steps such as reading every file and sandboxing scripts.